**Path-building exercises for the Claude API beta**

Each exercise asks for a method and path in the Claude API beta. Braces mark a placeholder for an ID. The point to settle each time is whether the object is nested under a parent or has a top-level path.

**Exercise 1.** Add a resource to a session, then list that session's resources.
*Answer:* Session resources are nested under the session. Use `POST /v1/sessions/{session_id}/resources` to add one and `GET /v1/sessions/{session_id}/resources` to list them.

**Exercise 2.** Read, change and remove one session resource.
*Answer:* All three operations share `/v1/sessions/{session_id}/resources/{resource_id}`. The methods are `GET` to retrieve, `POST` to update and `DELETE` to delete.

**Exercise 3.** Create a memory and list the memories alongside it.
*Answer:* Memories are nested under a memory store, so the store's ID is required. `POST /v1/memory_stores/{memory_store_id}/memories` creates a memory, and `GET` on the identical path returns the list.

**Exercise 4.** Retrieve one memory and then update it.
*Answer:* Send `GET` and then `POST` to `/v1/memory_stores/{memory_store_id}/memories/{memory_id}`.

**Exercise 5.** Fetch a single deployment run.
*Answer:* This case is not nested. Deployment runs have their own top-level path, so the call is `GET /v1/deployment_runs/{deployment_run_id}`, with no deployment ID in it. `GET /v1/deployment_runs` lists runs.

Exercises 2 and 4 need two IDs in the path, the parent's and the child's, while exercise 5 needs only the run's ID.